# Design note: the Claude Science desktop app on managed Windows PCs

**Scope.** This note records how the standalone Claude Science desktop app behaves on company-managed Windows machines. The app is closed and no longer offered for download. Access ended on December 16, 2026, and on January 8, 2027 for Enterprise.

**Network.** Claude Science follows the proxy configured in Windows proxy settings, and it trusts corporate root certificates installed for the whole computer. As a result, most managed PCs need no Claude Science configuration for a corporate network. The first launch does involve a download: the app fetches its app window engine (about 150 MB) from `downloads.claude.ai` and sets up the sandbox before any window shows, so that start takes longer than later ones. Setup of the starter Python and R environments continues in the background for several minutes afterward.

**Updates.** The app checks for updates in the background. When one is ready it displays **Update available**, and the user installs it with **Restart to update**. Administrators who distribute the app themselves can turn off the background check in `config.toml`:

```toml
[update]
auto_update = false
```

**Storage.** Only folders on local NTFS or ReFS drives can be granted to the app. Network shares and mapped network drives are excluded, as are FAT and exFAT drives, which covers many USB sticks and memory cards. A whole drive such as `D:\` can't be granted either. A team that keeps datasets on a shared drive has two routes: copy the files to a local folder, or attach them in the chat.